Two very different jobs share one Claude Opus 5.5 integration at an online pottery school. Teachers streaming a class want suggested replies to chat questions sooner than they get them. Separately, thousands of old lesson descriptions need rewriting, and no one is waiting on those. Both jobs currently pay the base price of $4 input and $20 output per million tokens.

Claude Platform has an option for each. The rewrites suit the Batch API, which discounts both input and output by 50%, bringing Claude Opus 5.5 to $2 and $10 per million tokens. The live replies suit fast mode, which delivers faster output from Claude Opus 5.5 at premium pricing.

The developer routes by urgency: backlog work goes to batches at half price, and only the on-air replies are candidates for the fast mode premium.